# Q&A: missing fields and older versions in Claude Code MCP tasks

MCP servers can answer a Claude Code `tools/call` with a task (MCP tasks extension) and then report progress in replies to `tasks/get`. These answers cover what happens when a server leaves something out.

**What polling rate applies if I never send `pollIntervalMs`?**
Outside the cloud, 2000 milliseconds, and the same for `null`. A number you do send is held between 250 and 30000 there, so 100 becomes 250 and 60000 becomes 30000. Claude Code takes the value afresh from each `tasks/get` response. Cloud sessions and claude.ai chats follow different intervals.

**Can the task answer skip `createdAt`, `lastUpdatedAt` or `ttlMs`?**
Claude Code v2.1.317 and later accept that, although the extension requires the three fields. Earlier versions failed the call with the `Unsupported result type` error, and did the same for `"pollIntervalMs": null`. For broad compatibility, include all three and give `pollIntervalMs` a number or drop it.

**How long can a `taskId` be?**
Up to 1,024 printable ASCII characters with no spaces. The cap was 128 before v2.1.332, which makes 128 the safe length across versions.

**What does Claude see when a `failed` task has no error message?**
The extension requires a top-level `error` object shaped `{ code, message, data }`, and Claude normally gets its `message`. If that is missing, `statusMessage` is used, and the last resort is the text `Task failed`.

**And for a `cancelled` task?**
Claude receives `statusMessage` when present, and otherwise `Task was cancelled by the server`.